**Community listings and sign-up with Claude**

A Community listing doesn't qualify a connector for sign-up with Claude, the beta feature that lets new users create an account with the developer while adding the connector. The connector needs a Verified listing instead. Verification alone doesn't complete the requirement: the listing also has to be published, and it has to have one server address.